Sorting by time is all a regional newspaper's developer has left: today's results display a sign-off, and its timestamp equals nothing in the event store.

The Compliance API's Security posture check decides by direction. If no activity is stored, or every stored one is older than `attested_at`, the verdict is Look into under the placeholder rules. The job reads the Activity Feed again and stores and flags a placeholder (a stand-in record kept apart from stored activities) only if nothing arrives within 15 days of `attested_at`. On the first run it stores one at once, with no review.

If an `attested`, `changed`, `renewed`, or `cleared` activity is newer than `attested_at`, the job looks for another activity from almost the same time. Finding one makes it Expected, because such changes can be stored in either order. Otherwise it is a Look into: contact Anthropic support once, after the next run that reads the organization repeats it.